The text that a user would read came out at roughly 400–480 tokens whichever level Claude Opus 5.5 ran at, from `low` up to `max`. A word limit in the prompt ("Give a recommendation in under 200 words") fixed that size. Total output still moved from 468–495 tokens at the bottom level to 3,352–6,835 at the top in Anthropic's three-run example. Thinking tokens made up the gap between these Claude API effort levels, the values that set how many tokens a response gets.